**Is a partner program needed to publish a Claude plugin?**

An author who has built a Claude plugin doesn't have to apply to a partner program before offering it for publication. What is required is a paid Claude plan. Inside a Team or Enterprise organization, a member who wrote the plugin has an Owner submit it, because Owners handle submission on those two plans. These are the eligibility rules for Anthropic's directory, the listing where people find and add plugins on claude.ai, reached through the developer portal.